A reporting job built on the Claude Enterprise Analytics API can come up empty in two places, without any error, once it sends API version `2026-10-21`. If it reads `summaries` from activity summaries, it must switch to `data`. If it identifies users by `actor.email` in the per-user usage and cost reports, the field to use now is `actor.email_address`.